After his company rolls out new hooks for Claude Code, an application security engineer runs `/security-review` and notices unfamiliar text in the output. He collects three fragments from his own and his teammates' sessions:

```
Not run in /<name>
Ran anyway in /<name>
[not run: blocked by hook
```

He suspects that the review command is broken. All three messages actually belong to one topic, PreSkillShellCommand decision control. They can come from `/security-review` or from any Claude Code skill that injects dynamic context, meaning a skill that runs shell commands to supply context. Knowing that, he searches for PreSkillShellCommand decision control by name and brings the fragments to the colleague who configured the hooks, noting which skill name appeared after each slash.